Storing plugin access rules from a Claude Enterprise organization in a table calls for a composite key, because the Plugins API gives these records no `id`. Each is identified by `plugin_id` together with `target`, where a group target looks like `{"type": "rbac_group", "rbac_group_id": "rbac_group_01F3xQqQzXyWvUtSrQpOnMlK"}`. Further columns would be `installation_preference`, `created_at` and `updated_at`. A "changed by" column cannot be filled from the record itself; the actor is found on the `plugin_installation_preference_updated` activity event. The record is an installation setting, with `type` set to `plugin_installation_setting`.